Smart workflows and Smart goals are two Asana AI features that use Claude. With Smart workflows, which are built with AI Studio, teams build workflows with AI agents and pass off their busy work. Smart goals helps users draft more effective goals and standardize them across an entire organization. Both appear in Anthropic's customer story on Asana.